Consider a job that has to summarize thousands of product reviews with Claude, where nobody is waiting on any single answer. Those Messages API requests can be submitted together in one batch and processed asynchronously, and they then cost half of the standard price. Claude Platform's name for this way of sending requests is batch processing.